Three moves let Python code authenticate to the Claude API with an in-memory JWT-SVID, the identity token from Idira Secure Workload Access (SWA). First, open a connection to the SWA Agent with the third-party library from `pip install spiffe`. Second, wrap the fetch in a function that returns the token string. Third, give that function to the Anthropic Python SDK.

```python
import os
import anthropic
from anthropic import WorkloadIdentityCredentials
from spiffe import JwtSource

AUDIENCE = "https://api.anthropic.com"
jwt_source = JwtSource()  # uses SPIFFE_ENDPOINT_SOCKET

def fetch_jwt_svid() -> str:
    svid = jwt_source.fetch_svid(audience={AUDIENCE})
    return svid.token

client = anthropic.Anthropic(
    credentials=WorkloadIdentityCredentials(
        identity_token_provider=fetch_jwt_svid,
        federation_rule_id=os.environ["ANTHROPIC_FEDERATION_RULE_ID"],
        organization_id=os.environ["ANTHROPIC_ORGANIZATION_ID"],
        service_account_id=os.environ["ANTHROPIC_SERVICE_ACCOUNT_ID"],
        workspace_id=os.environ.get("ANTHROPIC_WORKSPACE_ID"),
    ),
)
```

The function travels as `identity_token_provider` inside `WorkloadIdentityCredentials`.